During a maintenance window at a university lab, Kwame takes the configuration server offline. The next researchers who launch Claude Desktop can't start a session, and their scheduled tasks don't start either. He had assumed that the connection set on each device would cover the gap.

His devices set both a bootstrap URL, which points at that server, and their own inference connection, the route for model requests. Claude Desktop v20.24353.0 (2027-01-05) changed how such devices in third-party (3P) deployments behave. Once the server has named a different connection, sessions and scheduled tasks can't start after a launch until the server sends a valid connection.

Kwame's server had named a different one, so he brings it back up. From this version on, he has to keep the server reachable.